**`403` and `401` for requests from self-hosted agents**

`403` tells a self-hosted Claude Managed Agents deployment that a scope is missing from its request to an MCP server, while `401` tells it that the access token is absent or invalid. The MCP server's owner configures both answers. They follow from a check made before the server acts on any request: the server verifies or introspects the token and examines its issuer, expiry, scope, and audience. The tokens in question are those that the deployment obtains by trading workload authorization grants, which are JWTs it signs, at an OAuth authorization server.